**`thread_not_found`: three recovery steps**

`thread_not_found` on a Claude API message thread (beta) is fixed by a replay. First, strip `cache_control` breakpoints from earlier messages in your copy. If you place message breakpoints yourself, keep one on the last block so that the request stays within the limit of 4. Second, send the full conversation in a new create request with `system` and `tools`, omitting a response that stopped with `schema_enforcement_failed`. Third, continue from the new `id`. In Python, with `history` as the cleaned copy:

```python
replay = client.beta.messages.create(
    model="claude-opus-5-6",
    max_tokens=1024,
    system=system_prompt,
    tools=tools,
    messages=history,
    thread={"type": "create"},
    betas=["message-threads-2026-08-12"],
)
```